Enterprise-managed auth gives admins on Claude's Team and Enterprise plans central control over connector access. They decide which connectors are enabled, which groups or roles receive each one, and at what access level. Admins also pick the permissions that Claude can request when members connect, and they can narrow that set further for individual roles, so that different teams get access that fits their work.